**Q: My team's `.mcp.json` defines a server with `headers`. I added the same name at local scope with only a different `url`, expecting the headers to carry over. Does Claude Code combine them?**

It doesn't merge them. When one MCP (Model Context Protocol) server is defined in several places, Claude Code makes a single connection and takes the whole entry from whichever definition has the highest precedence. Fields from other scopes are not mixed in. Local scope outranks project scope, so your private entry wins in full and the `headers` in `.mcp.json` go unused. Put every field you need, headers included, into the local entry.